A developer at a translation agency picked a short name for the Google Cloud Storage bucket that Anthropic will use, and the Terraform apply says it's already taken. He plans to edit the name and rerun in the same folder.

Customer-owned storage in Enterprise Frontier Safeguards (in beta) calls for a fresh start here. Delete the storage destination, which is the Claude Console's name for Anthropic's record of your bucket (an External Storage in the Admin API). Then create and test the bucket again with a new name and a new empty folder. The key and roles from the first apply stay in your project.

Follow the same steps if **Test setup** or the Admin API's activate request says that another organization has used the bucket. In that case the first apply's bucket, key, and roles all stay where they are.